What does one finished meeting summary cost? A note-taking product needs the answer per task, but each task spans several Claude API requests. Quick drafts go to Claude Haiku 5.5, and rush jobs go to Claude Opus 5.5 at its paid higher speed.

Price five counts from each response's `usage`, each at its own rate: uncached input, 5-minute cache writes (1.25x the input price), 1-hour cache writes (2x), cache reads, and output. Add the results across all the task's requests. The Usage and Cost Analytics API reports the aggregate.

Two adjustments apply to this product. When `usage.speed` is `"fast"`, the request ran in fast mode and takes the fast mode rates. Claude Haiku 5.5 rates depend on each request's prompt length, so choose them request by request, and count cache reads and cache writes as part of that length.